To give members an updated release of a Plugin that the organization owns, a developer uploads the files of the new version through the beta organization Plugins API on the Claude platform. Members are then served that newly uploaded version, unless someone has pinned the version that the Plugin serves. The upload is a `POST` request to the Plugin's versions path, and the endpoint that handles it is called Create Plugin Version:

```
POST /v1/organizations/plugins/{plugin_id}/versions
```